`merge:shipping` and `merge:orders` are the paired verdicts that the single loop plan of 2026-10-09 gave the orders and shipping subagents in the support-desk example of anthropics/single-agent-loop-kit (as-tool run). Orders got `merge:shipping` because shipping never runs without it and, in that chain, its only job is to hand over a tracking id. Shipping got `merge:orders` because it cannot start without the orders result and reads under a thousand tokens, about 760 input tokens per call. Both verdicts carry high confidence.